**Design note: what goes into the Claude apps gateway image on AWS**

*Scope.* This note covers the container image built by the `examples/gateway/aws` bundle in the `anthropics/claude-code` repository. Claude apps gateway is the private endpoint that signs developers in and forwards their Claude Code requests to Amazon Bedrock. Next to the `Dockerfile`, the bundle ships `setup.sh` for scripted ECS Fargate provisioning, a `gateway.yaml.example` template and a `terraform/` directory. It is an example to review and adapt for infrastructure you manage, with no claim to being a supported production deployment.

*Contents.* The `Dockerfile` starts from the prebuilt `linux-x64` binary and copies in two files: your completed `gateway.yaml` and the AWS RDS certificate bundle.

*Producing the config.* `gateway.yaml` begins as a copy of `gateway.yaml.example`, where optional keys are present but commented out. No `REPLACE_ME` placeholder may remain when you build.

*Secrets.* Baking the config into the image does not bake in credentials. The file holds no secret values, because each credential resolves at boot through `${VAR}` expansion.

*Consequence 1: config edits are rebuilds.* The file lives inside the image, so changing it means building again under a new tag. `setup.sh` handles this by tagging each image with a hash of the file.

*Consequence 2: the certificate bundle can go stale.* `setup.sh` downloads the RDS certificate bundle only when the file is missing from the build context. After AWS rotates its certificate authority (CA), an old copy would stay in place. Delete the file from the build context and rebuild under a new tag.